Something has to sign the tokens that your back end presents when it authenticates a confidential client for signing in with Claude, which is in beta. AWS, Google Cloud, or Kubernetes can do it. So can another OpenID Connect (OIDC) provider acting as a federation issuer, on the condition that you control the JWT's audience. The Claude Console calls this signer the **Identity provider**. To add one, use **Register a new issuer**, complete the details, and finish with **Register**.